**A scheduled run that stalls on the same MCP tool every time**

Most permission prompts in a Claude Code Desktop scheduled task can be cleared for future runs by selecting "always allow" once. Certain MCP (Model Context Protocol) tools never present that choice and ask again on each call, so every run that uses them stops and waits. These are the tools marked `requiresUserInteraction`.